A Zoom token refresh that fails with "Invalid refresh token" (4735) is caused, according to the Zoom plugin's OAuth token lifecycle guide, by using an old refresh token after it was rotated. Rotation means that Zoom issues a new refresh token on each refresh and invalidates the previous one. The guide suggests two checks: confirm that the database is saving the new refresh token, and confirm that the code updates both `access_token` and `refresh_token`.